Recovering from a message that was cut off means re-reading the notes file and carrying on from its last entry, never beginning again, under the instructions of `/math-proof:solo` in Anthropic's math-proof plugin for Claude Code. For this reason the skill asks that every settled item go into `notes.md`, including proved lemmas, reductions, the exact statement currently being tried, and dead ends along with the reason they fail. Claude is also told to keep going once each entry is saved.